Deciding on a pending spend limit increase request in the Claude API's beta Spend Limits API takes a `POST` to that request's path with the decision appended. To grant the request, the caller ends the path in `/approve`; to turn it down, the caller ends it in `/deny`. These are the Approve and Deny Spend Limit Increase Request endpoints.

```
# approve
POST /v1/organizations/spend_limit_increase_requests/{spend_limit_increase_request_id}/approve

# deny
POST /v1/organizations/spend_limit_increase_requests/{spend_limit_increase_request_id}/deny
```